`client.Beta.Organization.ServiceAccounts.Workspaces.List` is a beta method in the Anthropic Go SDK that lists the workspace memberships of one service account. It calls GET /v1/organizations/service_accounts/{service_account_id}/workspaces. After the context it takes the service account ID as a string and params of type `anthropic.BetaOrganizationServiceAccountWorkspaceListParams`. The result is a `*pagination.PageCursor[anthropic.BetaServiceAccountWorkspaceMember]` and an `error`.

```go
client.Beta.Organization.ServiceAccounts.Workspaces.List(ctx context.Context, serviceAccountID string, params anthropic.BetaOrganizationServiceAccountWorkspaceListParams) (*pagination.PageCursor[anthropic.BetaServiceAccountWorkspaceMember], error)
```